**How design patent infringement is judged**

To decide whether a product infringes a design patent, the two designs are compared in overall ornamental appearance through the eyes of someone who knows the prior art designs, asking if that person would be deceived into taking them for the same design. What sets the patented design apart from prior art must have been appropriated, although "point of novelty" now serves only as a guidepost within the inquiry. This is the ordinary-observer test, which Anthropic's `/ip-legal:infringement-triage` skill (claude-for-legal repository) attributes to the Federal Circuit's 2008 en banc decision in *Egyptian Goddess, Inc. v. Swisa, Inc.*, 543 F.3d 665.